`BetaMessageContentAggregator` is the aggregator for streams that come from `client.Beta.Messages` in the Claude API C# SDK. An aggregator collects streaming events as the code reads them, so the SDK can build the final message from the same pass. On the beta client it takes the place of `MessageContentAggregator`, which is the class used with `client.Messages`.